Month-end-prep, the month-end close skill in Anthropic's Small Business plugin, requires a statement of sources in its close packet, the document that the close produces. The packet has to say what it was built from, and it has to say what wasn't available. The skill's reason concerns the readers: the packet gets forwarded to accountants and lenders.